**I'm writing onboarding notes for new hires. Which install methods exist for Anthropic's `ant` CLI, and which platform does each one cover?**

List three methods for `ant`, the command-line tool for the Claude API.

The curl install script covers macOS, Linux and Windows Subsystem for Linux (WSL):

```bash
curl -fsSL https://platform.claude.com/install/ant.sh | sh
```

Homebrew is for macOS:

```bash
brew install anthropics/tap/ant
```

A source build with `go install` requires Go 1.26.11 or later and puts the binary in `$(go env GOPATH)/bin`, which has to be on `PATH`:

```bash
go install github.com/anthropics/anthropic-cli/v2/cmd/ant@latest
```

End the notes with a verification step that applies to all three: `ant --version` confirms that the installation worked.